Seeing usage credit spending land a little above the configured amount is expected on Claude Team and seat-based Enterprise plans. The cause is timing: a message is approved while the member is still under the cap, and its tokens are counted after processing, so that one message may push the total over. Every request that follows gets blocked. This small overshoot is how the spend limit check works.